ZDR access confirmation, the check that zero data retention (ZDR) is on before your eligible customers' Claude traffic moves, works in two ways. For Amazon Bedrock, Claude Models on Google Cloud (Google managed), and Microsoft Foundry, the confirmation comes from your Anthropic account team. For the other platforms, such as the Claude API, you do it yourself by confirming the retention settings of your workspaces and sending a test request.